The social-content-engine skill, part of Anthropic's small-business plugin in the knowledge-work-plugins GitHub repository, has a worked example about Okonkwo Mechanical, a made-up HVAC company. Its owner, Ray Okonkwo, is on HubSpot Starter, a plan that in the example includes no social scheduling. The skill therefore cannot stage posts in HubSpot and runs its CSV path instead. Ray receives a file named `content-calendar-july.csv`, holding the same dates, captions and images as the planned calendar, which he can import into Buffer or Later.